# Where the seconds go: a latency model for Claude-powered agents

Three quantities describe the speed of an agent built on the Claude API. Time to first token (TTFT) is the wait before any response appears. Time to last token (TTLT) is the wait for the complete final response. Output tokens per second (OTPS) is the generation rate between those two points. The Claude Cookbook's latency optimization notebook relates them in one approximation:

```
TTLT ≈ calls × TTFT + output tokens ÷ OTPS + additional client- or server-side latency
```

The first term charges a startup wait for every model call. The second is the time spent writing output tokens. The third covers work outside the model, such as tool lookups and network hops. With illustrative numbers, four calls at 1.5 seconds each, 600 output tokens at 60 per second and 2 seconds of tool lookups add up to 6 + 10 + 2 = 18 seconds per task. Shrinking any term lowers that total.

To collect measurements, the notebook's Python helper `timed_stream()` starts its clock immediately before sending a streamed request. It notes when thinking text first arrives, when answer text first arrives (TTFT) and when the reply ends (TTLT). OTPS has no timestamp of its own and is estimated afterward by fitting the equation to the recorded runs.

Task times are then summarized at two percentiles. Half of all tasks finish within p50, the median, and 90% finish within p90, so the pair describes both the typical experience and the slow one. A change can improve one percentile more than the other, and the one to prioritize is the one users feel. Long silences stand out to a person on a call, which points to p90. The typical wait matters to someone expecting a finished result, which points to p50. Stalls rarer than that call for a limit on the longest task.